**Which `Reveal` action exposes prompts and responses?**

*Claude Platform on AWS, Safety Cases API. Three `Reveal…` actions. Which ones unlock the flagged text?*

Just one: `RevealAccountComplianceReviewItem`, which authorizes `GET /v1/compliance/review/items/{id}`. It is the only IAM action that permits reading the prompts and responses of messages flagged by automated safety monitoring.

The other two stop short of message content:

- `RevealAccountComplianceReviewCases` authorizes `GET /v1/compliance/review/cases` and `GET /v1/compliance/review/cases/{id}`.
- `RevealAccountComplianceReviewNotices` authorizes `GET /v1/compliance/review/notices`.

A principal holding only the cases and notices actions is not authorized to read flagged prompts or responses. All three are account-scoped and take `Resource: "*"`.